**Years of REST habit tell me that updates are PUT or PATCH. Which of the two do agents and sessions take in Claude Managed Agents?**

Neither one: the update operations use `POST`, sent to the very path that `GET` reads from.

```
GET  /v1/agents/{agent_id}        GetAgent
POST /v1/agents/{agent_id}        UpdateAgent
GET  /v1/sessions/{session_id}    GetSession
POST /v1/sessions/{session_id}    UpdateSession
```

The ID in the path is what separates an update from a create, since `POST /v1/agents` and `POST /v1/sessions` with no ID are CreateAgent and CreateSession. SDK users never pick the verb: Python and TypeScript expose `retrieve` and `update` on `client.beta.agents` and `client.beta.sessions`, and Go names them `Get` and `Update`. Direct HTTP calls to these beta endpoints need the header `anthropic-beta: managed-agents-2026-04-01`.